Asking Claude to forget something can erase the relevant memory for good, but a request made within a Cowork project can remove entries from that project's memory alone. This applies where an organization deploys Claude Desktop with its own model provider. In such deployments, memory records the user's statements and not what Claude found out itself. Private details like a card number, pay or health are meant to be saved only on request, as Claude is instructed, although telling Claude that a stored private detail has changed leads it to update that detail.